**Q: Still on `claude-fable-5`. Do I have to upgrade before using progress updates to catch a quiet agent?**

**A:** No, `claude-fable-5` is supported. The pattern counts the tool-calling steps in which Claude shows the user nothing and then asks for an update. It is in beta under the header `thinking-display-updates-2026-08-18`, and nine models are listed for it:

- Fable: `claude-fable-5-2`, `claude-fable-5-1`, `claude-fable-5`
- Mythos: `claude-mythos-5-2`, `claude-mythos-5-1`
- Opus: `claude-opus-5-6`, `claude-opus-5-5`
- Sonnet: `claude-sonnet-5-6`, `claude-sonnet-5-5`

Request the updates with `thinking={"type": "adaptive", "display": "updates"}`, under which a `thinking` block with text is a progress update. If you later move to Claude Sonnet 5.5, note that it can read frequent text after tool results as a prompt injection, so cap reminders at two or three.